**Honestly a bit frustrated. My research agent on Claude Opus 5.5 barely digests what a lookup returns before it moves along. What levers do I have?**

You have two. Claude Opus 5.5 supports interleaved thinking, which is reasoning between tool calls, and it often skips that step when the next call looks obvious. To get more of it, either raise effort or ask for reflection in the system prompt. A line like this does the asking:

```text
After each tool result, reflect on what it shows and plan your next step before you act.
```

Keep the price in view as you tune. Every extra round of thinking is billed as output and afterward as input for the rest of the turn, so more reflection on results adds to the cost of a long loop.